**Multiple documents, anchors, aliases and tags in a policy file**

Splitting approval rules across several YAML documents in one file leads to a refusal, since Claude Approvals expects a single document. Using an anchor, an alias or a `!!` tag draws a warning at minimum. For values that need to be reused, the policy format has a top-level `locals` key, which maps names to values. These limits apply to the Claude Approvals policy file, `.claude/approvals.yml`.